**Q: Any way to run a script when Claude Code adds a task or checks one off?**

Yes. Claude Code offers two hook events for tasks, where a hook is a handler that executes automatically at a lifecycle point. `TaskCreated` fires when a task is being created via `TaskCreate`. `TaskCompleted` fires when a task is being marked as completed.

Although the names are in the past tense, both events fire while the action is taking place: as the task is being created, and as it is being marked complete. Both belong to the agentic loop within a turn. To follow a task from start to finish, register a handler on each of the two events.